A project manager must estimate how long a contractor will need to wrap all of Zoom's video library calls in a client library. Her first question is how many calls there are and how they are grouped.

The Zoom plugin for Claude, a partner-built plugin in Anthropic's knowledge-work-plugins repository, gives the counts in its reference for the Zoom Video Management API. It lists 25 endpoint operations, spread over 11 path templates and sorted under 5 tags. An operation is one HTTP method on one path, which is why operations outnumber paths: several methods share the same template. A tag is a grouping label. Channels has 6 operations, files has 1, Permissions has 4, Playlists has 7 and Videos has 7, adding up to the total of 25.